**What deleting the `cma` and `cma-server` namespaces removes**

The `cma` and `cma-server` namespaces hold the sandboxes and the servers of self-hosted Claude Managed Agents on Kubernetes, and uninstalling the stack deletes both. Everything in them goes too, including Secrets, the sessions' `/workspace` volumes, and any database inside them. A database outside those namespaces isn't touched. Every session loses its files, however old it is, so copy the files that you need before you start.